**A 400 error at session creation, or an empty web tool in a deployment**

One mismatch in Claude Managed Agents (beta) shows up in two ways. Session create requests, and session updates that introduce the mismatch, are rejected with a 400 error. Sessions launched by a deployment, whether scheduled or run manually, do get created, but the web tool yields nothing from the hosts the environment has not allowed. The cause in both cases is an enabled web tool in a `limited` environment whose `allowed_domains` includes an entry not covered by the environment's `allowed_hosts`.